**When screenshot pruning is worth it**

The computer-use-best-practices README in Anthropic's claude-quickstarts repository argues that screenshot pruning is only worth it if it actually prevents a summarization, the server-side condensing of the conversation. Carrying an already-cached screenshot for another turn costs almost nothing, while dropping it forces a re-cache of everything that sat after it. By the README's estimate, the saving pays back that invalidation only after the image would otherwise have been read on the order of ten more times. On short, screenshot-light tasks that never approach the summarization trigger, the cheapest setting is therefore not to prune at all.